Optimistic-only state, where a Flutter app's interface reflects an assumed video or audio change without taking it from the SDK's events, is something to avoid in a Zoom Video SDK app. The partner-built Zoom plugin in the anthropics/knowledge-work-plugins GitHub repository advises driving UI state from events instead, namely `onUserVideoStatusChanged` for video and `onUserAudioStatusChanged` for audio.